Will a switch from Sonnet to Opus raise the rate for prompts, for responses, or for both? For an application running on Claude Sonnet 5, 5.5 or 5.6, the answer is both: what it sends as input and what it receives as output are each priced higher on Claude Opus 5.6. A cost forecast built on the prices of any of those Sonnet models needs updating on both sides before the model ID becomes `claude-opus-5-6`.